**Why project identifiers shouldn't be parsed**

One project returned by the Claude Compliance API may have an identifier that starts with `claude_proj_`, as in `claude_proj_01Nm7PqRsTuVwXyZaBcDeFgH`, while another starts with `chan_`. Code that matches projects should therefore compare the entire string. Code that needs to know what kind of project it has (one with chats or one with remote sessions) should check `is_coordinated` and not the prefix. The opaque value in question is the `id` field of the response from `GET /v1/compliance/apps/projects/{project_id}`.